**Designing the screen with the link button**

Someone signed in to the wrong account, or lacking the right role, is poorly placed to connect a Claude organization to your product. Three pieces of copy address that in Linked billing (beta). Next to the button, display the account in your product that the link applies to. Explain that approval comes from a person holding the Admin or Billing role in the customer's Claude organization. Finally, ask that person to confirm the Claude account shown on the approval page.